**A workshop exercise for workflow automation and internal tools**

People whose work is in workflow automation, productivity or internal tools have a matching exercise among the breakouts of Anthropic's Agent SDK workshop, where agents are assembled from ready-made components without code writing. The agent they build prepares meetings, drafts emails and produces briefings for executives. That scenario is the `chief-of-staff/` breakout in the `02-breakouts` directory of the `anthropics/agent-sdk-workshop` repository.